**When Access Transparency starts recording in a new EFS workspace**

*If I create a brand-new workspace with EFS on, access logging is live from the first request. Correct?*

Only partly. A workspace that you create with Enterprise Frontier Safeguards (EFS) on does have Access Transparency on before its first request. Being on and recording are separate moments, though. Recording starts up to 2 hours after Access Transparency turns on, in new workspaces as well as existing ones, and access during those hours might get no record.

Access Transparency is the Compliance API record of access to your data by Anthropic personnel. This timing applies to platforms offering EFS to their customers on Claude Platform, Claude Platform on AWS, and Claude Models on Google Cloud (Anthropic managed).